A perfect 10/10 held across five consecutive configurations before quality dropped: Opus at high, medium and low effort, followed by Sonnet at high and medium effort, each passing every case in both of its trials. The first misses appeared when Sonnet's effort (the amount of thinking and tool-use tokens spent) went down to low, which produced 9/10 and then 8/10. These results came from the ten-claim insurance adjudication eval that the Claude Cookbook cost optimization guide of August 9, 2026 ran on the Claude API.